**Organizing cards on a Canopy board**

To narrow a board down, the design offers quick filters on assignee, type and priority; to split it into groups, it offers swimlanes by assignee, epic or priority. A column can carry a work-in-progress (WIP) limit, which comes with a visual warning, and cards move by drag and drop, either across columns or up and down inside one. Having several boards in one project is labeled "future". This is the board management design for Canopy, a JIRA-like app, in `prompts/canopy/BUILD_PLAN.md` of the archived repository anthropics/riv2025-long-horizon-coding-agent-demo.